Two dates show up in the sample curl request for artifact analytics in the Claude API, and they do different jobs. `2026-09-01` is the UTC day being reported and travels in the `date` query parameter. `2026-10-21` is not a reporting day; it travels in a header that Get Artifact Activity (`GET /v1/organizations/analytics/artifacts`) treats as optional. That header is `anthropic-version`, added in curl as:

```bash
-H 'anthropic-version: 2026-10-21'
```